A junior associate is handed a brand-new dispute on Friday afternoon and asks Claude for witness questions straight away, before the matter has been opened. Under the deposition-prep skill in Anthropic's claude-for-legal litigation-legal plugin, the request is refused. The skill has a conflicts gate that it labels unbypassable. Before building an outline, Claude is told to look for the matter slug, the matter's identifier, in this log:

```
~/.claude/plugins/config/claude-for-legal/litigation-legal/matters/_log.yaml
```

When the matter is missing, Claude is to refuse and route the associate to `/litigation-legal:matter-intake`, saying among other things, "the conflicts check is the gate." Intake is the step that runs the conflicts check, sets up the matter workspace and writes the `_log.yaml` row that deposition-prep reads. The associate runs intake first and then asks again.